**Q: If a community skill's repository has no new commits, legal-builder-hub leaves it alone and assumes it's fine, right?**

No. In the legal-builder-hub plugin from Anthropic's claude-for-legal repository, the auto-updater treats a stale `last_verified` date as a trigger for re-verification even when the git SHA, the commit identifier, hasn't changed. `last_verified` is the frontmatter field where an author records when they last confirmed that the skill's bundled references were current.

The hub's skill-installer uses the date as well. Before executing, it checks `last_verified` against the skill's `freshness_window`, the period for which the author's verification is good. If the skill is past that window, the installer surfaces a warning before running.